**Permissions for managing workspaces**

*New here! Our platform team wants a script that creates and tidies up workspaces on Claude Platform on AWS. Which permissions exist for that?*

Claude Platform on AWS controls access through AWS IAM, and five actions in the `aws-external-anthropic` namespace cover workspace management:

- `CreateWorkspace` authorizes `POST /v1/organizations/workspaces`.
- `GetWorkspace` authorizes `GET /v1/organizations/workspaces/{id}`.
- `ListWorkspaces` authorizes `GET /v1/organizations/workspaces`.
- `UpdateWorkspace` authorizes `POST /v1/organizations/workspaces/{id}`.
- `ArchiveWorkspace` authorizes `POST /v1/organizations/workspaces/{id}/archive`.

For tidying up, your script needs `ArchiveWorkspace`, because workspaces can be archived but not hard deleted. `ListWorkspaces` is account-scoped, so grant it with `Resource: "*"` and not a workspace ARN.